**Our weekly report job started failing with a 403 from the Claude Messages API, days after we enabled the IP allowlist. Related?**

Quite possibly. With the IP allowlist (beta) on, the Messages API rejects a request from an unlisted address with a 403 `permission_error` and the message `Your IP address isn't in this organization's allowed range.` A job that runs only daily or weekly won't reveal a missing address until its next run, which can be long after you saved the list.

Add the public address that the job's traffic leaves from, and keep watching your applications for 403 `permission_error` responses until the infrequent jobs have run. In a Claude Enterprise organization, also ask users on each network to confirm that they can still open Claude.